**I've used BM25 as a black box for a while. What does it actually do with my query, step by step?**

BM25 (Best Match 25), a lexical search algorithm popular in retrieval-augmented generation (RAG) pipelines, handles a query in four steps, as Anthropic's Claude with Google Cloud's Vertex AI course describes them:

1. It tokenizes the query, breaking the user's question into individual terms.
2. It counts term frequency, meaning how often each term appears across all documents.
3. It weights terms by rarity, so terms used less frequently receive higher importance scores.
4. It finds the best matches by returning chunks that contain more instances of the higher-weighted terms.

A rare term like "INC-2023-Q4-011" thus influences the ranking far more than a word like "the".